**Q: What decides whether the commercial-legal amendment-history skill gives me a full summary or follows one clause?**

The deciding factor is whether your request names a provision. The amendment-history skill in Anthropic's claude-for-legal commercial-legal plugin has two modes. Mode 1, a summary of all changes, runs when no specific provision is mentioned; its trigger phrases include "what changed", "summarize amendments" and "what does this contract look like now". Mode 2, a provision trace, runs when a specific clause or topic is named; its triggers include "where's the [clause]", "how did [term] change" and "find the indemnity". When a provision name is clearly stated, the skill's instructions send Claude straight to Mode 2.